**`get_forecast` in the Rust MCP weather server**

`get_forecast` is the forecast tool of the Rust Model Context Protocol (MCP) weather server tutorial (revision 2026-07-28, `rmcp` crate). It makes two requests. The first goes to `{NWS_API_BASE}/points/{latitude},{longitude}`, where `NWS_API_BASE` is the weather service's base URL, and yields the forecast URL. The second fetches that URL. The tool keeps the next 5 periods with `.take(5)`, then returns text joined with `\n---\n` plus a structured `Forecast` through `dual_channel_result`, the server's helper that fills both `content` and `structured_content`:

```rust
let text = forecast
    .periods
    .iter()
    .map(format_period)
    .collect::<Vec<_>>()
    .join("\n---\n");

dual_channel_result(text, &forecast)
```